**Q: Which part of the 400 should I read when self-hosted Claude Managed Agents rejects my web-enabled agent, and what do I do with it?**

Read the tail of the message. It points to one of two causes.

If it closes with wording such as `web_search is turned off`, web tools are disabled on the server. Turn them on there or, if the agent can work without that tool, set `"enabled": false` in the agent's entry for it.

If it names a domain that isn't allowed or a maximum content size, the agent goes beyond the server's limits on what agents can read. Update the agent to stay inside those limits.

Until the agent and the server's `web_tools` settings agree, both saving the agent and starting a session with it keep failing.